Spotify's Chief Architect and VP of Engineering, Niklas Gustavsson, reported two personal gains from AI coding agents when he spoke with Boris Cherny of Anthropic in Office Hours. He said he was more productive, in that he could bring more value from his work. He also said he could solve problems that he really could not solve before. His example was jumping into code bases that would previously have taken him days or weeks to get into, and contributing things to them.